Working on PDFs from Python and working on them from the shell are both open to an agent in a `cloud` environment of Claude Managed Agents (beta). The Python path uses pypdf, present for the default `python3` and not for the other versions. The shell path uses `pdftoppm` and `pdftotext` from Poppler, along with `qpdf`. If the agent instead has to typeset a document, `latexmk`, `xelatex` and `pdflatex` are available through TeX Live.